**From claim to stop: following one work item**

A work item in a self-hosted environment for Claude Managed Agents (beta, header `managed-agents-2026-04-01`, on the Claude API and Claude Platform on AWS) starts in the environment's queue. This walkthrough uses the Python SDK, where `work.poller()` is the helper that polls the queue and gives your loop each claimed session.

**Claim.** The poller claims the item. A claim can go unacknowledged, and the `reclaim_older_than_ms` option covers that case by reclaiming items that were claimed but never acknowledged within the milliseconds you specify.

**Work.** Your loop body determines how the session is handled.

**Stop.** A stop signal is posted for the item. Who posts it depends on how the work was done:

| What the loop body does | `auto_stop` | Who posts the stop |
| --- | --- | --- |
| Finishes the work itself, using neither route below | `True` (the default) | The poller, once the loop body finishes with the item |
| Calls `handle_item()` on an `EnvironmentWorker` | `False` | `handle_item()` |
| Launches a sandbox and moves on | `False` | The worker inside the sandbox |

`EnvironmentWorker` is the SDK helper that handles polling, setup and tool runs. Its `handle_item()` method processes one item that a poller has already claimed, and it sends the stop on its own, which is why the poller's automatic stop is turned off.

The third row carries an obligation. With `auto_stop` set to `False`, the poller sends nothing, so whatever runs in the sandbox must post the stop when the session's work ends. Both `ant beta:worker run`, the CLI command that handles one claimed session and exits, and `handle_item()` do this.